An admin who wants to cap what Claude spends in Slack, or check how close a given channel is to its cap, will not find those controls on the main Claude Tag admin page. Both the limits and each channel's spend measured against them sit on the Claude Tag usage page, `claude.ai/admin-settings/usage/claude-tag`. Organizations billed through a reseller do not have access to that page.